Computer use and browser use tools must be declared in the `tools` array of a Claude API request, even when the `inline-tools-2026-09-15` beta is active. That beta normally lets a `tool_addition` block in a `role: "system"` message carry a complete tool definition, but for the duration of the beta these two tools cannot be defined that way. To bring either one into play later in the conversation, add it by reference, a form of change that the same header also covers.